**Hi, new to this. Our admin talks about Quick, Standard and Deep reviews, but the activity log says low, medium and high. How do they line up?**

They are the same three levels of Claude Code Review: "low" is Quick, "medium" is Standard and "high" is Deep. In the Compliance API's `claude_code_review_repository_updated` activity, `review_level` is the level now set for the repository's code reviews and `previous_review_level` is the level before the change, absent when none was set. If `review_level` is missing, the repository has no level of its own. It then uses the organization-wide level, which appears as `review_level` on the `claude_code_review_config_updated` activity. When no organization-wide level is set either, Standard applies.